A team lead at an agricultural software company, Mei, inherits a project where every function Claude can call is paired with a long hand-written JSON description. Whenever a developer changes a function, someone has to update the JSON too, and reviewing both is slow.

Moving the tools to the MCP Python SDK, the official Python library for Model Context Protocol servers, addresses this. Tools become straightforward Python function definitions, which are more maintainable and easier to test than hand-written schemas. Claude still gets all the metadata it needs, because the SDK generates the schema from the decorated function. In version 1 (installed with `"mcp[cli]<2"`), with `mcp` as a `FastMCP` server, `Field` from `pydantic` and `crops` as a dictionary:

```python
@mcp.tool(
    name="read_crop",
    description="Return the crop planted in a field."
)
def read_crop(
    plot_id: str = Field(description="Id of the plot")
):
    return crops[plot_id]
```